**I changed a setting in the Claude for Government portal. Do I now have to push a new profile through Intune to every laptop?**

No. Configuration changes that you make in the Claude for Government portal do not need to be pushed to devices, because Claude Desktop fetches them from Claude for Government by itself. The device needs a setting that tells the app where to reach Claude for Government (the bootstrap address), and a management tool such as Intune, Configuration Manager, or Jamf delivers that address as a configuration profile. Once it is in place, the available products and features, connectors, usage limits, and banner message are controlled from the portal's tenant and organization configuration pages. Claude Desktop re-checks for changes to them periodically while it runs and at each launch.